**Writing IAM policies for Claude Platform on AWS. Which actions does the Compliance API need?**

Two actions, for two jobs.

To enable the Compliance API, the IAM principal needs `UpdateComplianceSettings` on `Resource: "*"`. That holds for both ways of enabling it: opening the Claude Console with the Admin role and turning on the **Compliance API** toggle on the Compliance page, or calling Update Compliance Settings with AWS credentials.

To read the Activity Feed, the calling principal needs `ListComplianceActivities`, and the requests use AWS credentials.

There is no compliance key to provision. A Claude Platform on AWS organization completes only the enablement step and creates neither a Compliance Access Key nor an Admin API key.